Every Sunday, a seventh-grade science teacher rewrites one lesson three times for students reading at different levels, pasting the same long instructions into a chatbot each week. Claude for Teachers, free for verified US K-12 educators through July 30, 2028, is built for this work. It comes with teaching skills for lesson planning and differentiation that are grounded in learning science.

The offering provides Pro-level features, meaning those of the Claude Pro plan, and includes Claude Code and Claude Cowork. Education connectors from partners are part of it as well, among them MagicSchool, TeachFX, and Canva for Education. It also carries FERPA-aligned protections.

She can get access by verifying with her school email, or through district single sign-on if her district has set up a Claude for Teachers organization.